Claude Science was used in astrophysics to build the first full-sky ultraviolet map, according to Anthropic's announcement of December 15, 2026. It combined and calibrated surveys that each cover only part of the sky, then predicted the roughly one-third of the sky that had never been observed. Anthropic said the work took several days, compared with weeks by hand.